**Aren't `api_key_ids[]` and `actor_ids[]` interchangeable if I pass the same `apikey_...` ID? I get different results from Claude's Usage and Cost Analytics API.**

They answer different questions in this beta API. `api_key_ids[]=apikey_...` matches every request that the key authenticated, regardless of who gets the attribution. `actor_ids[]=apikey_...` matches only requests attributed to the key itself, meaning the key is the `actor`.

Key type explains the mismatch. Requests from a personal key or service account key are attributed to the linked user or service account, while a workspace key (legacy) is its own actor. To capture all traffic through a key in a Claude Console organization, use:

```text
api_key_ids[]=apikey_01Rj2N8SVvo6BePZj99NhmiT
```